**Workspace-scoped and organization-scoped keys in Terraform**

A workspace-scoped Developer API key fixes where the Anthropic Terraform provider acts: in the workspace that the key is scoped to. A personal key or service account key scoped to the organization has no such single workspace. The provider handles it as an organization-level credential for as long as the block omits `workspace_id`. Adding `workspace_id` makes the key act in the named workspace, and the key can then also manage the organization resources that accept it.

```hcl
provider "anthropic" {
  organization_id = "00000000-0000-0000-0000-000000000000"
  workspace_id    = "wrkspc_00000000000000000000000"
}
```